A university lab and a company sending heavy traffic may both wonder whether they can pay below the listed Claude API model prices. For the lab, academic and research discounts might be available. For the company, reaching a higher standard usage tier doesn't change the price, as those tiers use the listed rates. What might lower it is a volume discount, which Anthropic negotiates with high-volume users case by case.